**If I tell Claude "search at most twice," will that hold?**

*Hoping to manage it all in instructions rather than parameters.*

Treat instructions as steering, not as enforcement. With the web search tool on a supporting model such as `claude-opus-5-6`, a system prompt can nudge Claude to reach for search more readily or to lean toward answering from what it knows. A firm ceiling comes from the tool's `max_uses` parameter, which caps how many searches happen in a turn. In a Messages API request from Python, the two-search limit looks like this:

```python
tools=[{"type": "web_search_20250305", "name": "web_search", "max_uses": 2}]
```

The two work together: the system prompt shapes how eager Claude is to search, and `max_uses` sets the bound.